Pooled group budgets on Claude Enterprise plans, which give a group one shared monthly amount on top of each member's own spend limit, are managed only in Organization settings. The feature is in beta, and one of its beta limitations is that pooled budgets aren't available through the Admin API. An admin who wants to set, change, pause or remove one does so in Organization settings > Usage.